**Assistant message with a populated `files` array. How?**

*Assistants don't upload anything. Yet the Compliance API returned `"role": "assistant"` with entries under `files`, and my validator rejected it.*

Loosen the validator, because that response is legitimate. Attachments from the user are what `files` typically holds, but the array is not restricted to them. In the unified Claude experience, a chat that continues in a session in the cloud comes back from Get chat messages (Claude Enterprise only) as one chat, and files that Claude gave the user from that session can be listed in `files` on the assistant message. Read `files` on both roles, and avoid labeling every entry an upload. To download such an entry, pass its `id` to the content endpoint for `files`.